At `requires_action`, a Claude Managed Agents session with async tools (beta, header `managed-agents-2026-04-01`) limits what a request with a `user.message` event can hold. If the request also has a `user.interrupt` event or a `user.define_outcome` event, the API returns a 400. Each pairing has its own fix. Send the interrupt in a request of its own, and answer the calls before you define an outcome.